# Recipe: adjust the timeout and streaming partway through a turn

**Goal.** A turn began as a non-streaming request with a short time limit. The client wants to continue it with streaming and more time, using Resumable Messages.

**Prerequisites.** Resumable Messages is a beta feature, covered by your agreement with Anthropic (such as the Commercial Terms of Service) and the Beta Services section of the Service Specific Terms. Send the beta header `resumption-2026-10-08`. That holds on the Claude API and equally on the supported cloud platforms: Microsoft Foundry, Claude Platform on AWS, Amazon Bedrock outside AWS GovCloud, and Claude Models on Google Cloud, both Anthropic managed and Google managed.

**First request (relevant fields only):**

```json
{ "stream": false, "server_timeout_minutes": 15 }
```

The server timeout is the time the API spends on a single request. Leaving the top-level field out gives 60 minutes. Whole numbers from 15 to 60 are accepted, so the field can shorten the default but never extend it.

**Resuming request (changed fields only):**

```json
{ "stream": true, "server_timeout_minutes": 25 }
```

Add the resumption token from the stopped response and the appended blocks. Both edits above are legal, because `stream` and `server_timeout_minutes` belong to the short list of fields that a resuming request may alter. The others are `service_tier`, `max_tokens`, `thread`, the `thinking.block_binding` setting, the `mcp_servers` authorization tokens and `cache_control`. On a thread continue request, leave the top-level `cache_control` value alone.

**Platform note.** On Claude Models on Google Cloud (Anthropic managed), a request can end after 30 minutes with no token. Use a value from 15 to 29 there so that the turn can pause first.